**How Foundry hosting changes the model choice**

The hosting option on Microsoft Foundry decides how many Claude models can be used to summarize history while new turns arrive. Hosted on Anthropic, seventeen models are listed. Hosted on Azure, the number is seven: Claude Opus 5.5, Opus 5, Opus 4.8, Sonnet 5.6, Sonnet 5.5, Sonnet 5, and Haiku 5.5. No Fable or Mythos model appears among those seven. Under either hosting option, the feature is background compaction, in beta through the Messages API with the `compact-2026-09-04` beta header.